**When Claude Sonnet 5.5 makes many tool calls without a word to the user**

Long tool-calling turns on Claude Sonnet 5.5 can stay quiet for longer than a product wants. The code running the agent loop can detect this by tracking how many steps in a row passed with neither text nor a progress update for the user. Once the count reaches a threshold such as five, it adds a one-turn reminder following the most recent tool results, worded like "The user hasn't heard from you in a while: say in a few words what you're doing, then continue." The reminder is sent as a turn-scoped system message, a beta feature.